**Q: Getting a 400 from the Claude API when I send `inference_geo="global"` to `claude-opus-5-6`. Isn't global the default value? Why would it be rejected?**

`claude-opus-5-6` supports the parameter and `"global"` is a valid value, so check the workspace settings. A workspace setting called `allowed_inference_geos` restricts which inference geos (the geographies where model inference may run) that workspace can use. When a request specifies an `inference_geo` that isn't in this list, the API returns a 400 error. A workspace that allows only `"us"` will reject `"global"`.

You can send an allowed value instead, or omit the parameter so that the workspace's `default_inference_geo` applies. To change the list itself, use the Data residency page in the Claude Console or the Admin API. An organization admin may need to make that change.